`cptinstall.exe -uninstall` is the cleanup command for upgrades of a Windows app built on the Zoom Meeting SDK. The Zoom plugin's deployment guide in Anthropic's knowledge-work-plugins repository says to run it with administrator privileges before installing the new version, whenever users upgrade from an older version of the app. It ensures that users who had an older package can use the share function normally.

```cmd
cptinstall.exe -uninstall
```